A later revision of Inference hooks, the Claude Enterprise-only feature, may add messages whose `role` is neither `user` nor `assistant`, and an AI security server has to ignore them. It must do likewise with unfamiliar `metadata` keys, new `source.application` values, and content blocks or labels of a `type` it doesn't know. New kinds of actor are ignored too; today Anthropic sends only `"user"`. On an unfamiliar label or actor, `type` is the sole field you can rely on, and it is also the discriminator of the `actor` union.